Doublet detection identifies and removes multiplets, which are cases of two or more cells captured in one droplet. According to the scverse quality control guidelines of the single-cell-rna-qc skill in Anthropic's bio-research plugin, it is "Always recommended for droplet-based data". The guidelines name scDblFinder, scrublet and DoubletFinder as tools. Despite that recommendation, doublet detection is not included in the skill's own workflow for single-cell RNA-seq data.